Four numbers and one boolean summarize a paired comparison between a variant and its reference in a hillclimb `state.json` (claude-api skill, schema v2). They are the mean per-case delta, the two ends of a Wald confidence interval over those deltas, the case count, and a flag for whether the interval excludes zero. The type is `PairedDelta`. In this instance the interval spans zero, so `significant` is false:

```json
{ "mean": 0.02, "ci_lo": -0.05, "ci_hi": 0.09, "n": 30, "significant": false }
```